**Q: Simplest pick-one field for an MCP elicitation form? My values are already readable, so no separate labels needed.**

Use `UntitledSingleSelectEnumSchema`. In the Model Context Protocol (MCP) schema, version 2026-07-28, it is the `elicitation/create` form schema for choosing one value when the options have no display titles. It needs `type: "string"` and an `enum` array of strings to choose from, while `title`, `description` and `default` are optional.

```json
{
  "type": "string",
  "title": "Color Selection",
  "description": "Choose your favorite color",
  "enum": ["Red", "Green", "Blue"],
  "default": "Red"
}
```

"Untitled" refers to the options only. The field itself can still have a `title`, as "Color Selection" shows above.